**Q: Is it true that the public claude-code-playground repo is only a copy, and the real work is staged somewhere private?**

That's correct. Entries for anthropics/claude-code-playground are staged in a private source repository, and that private repository is the source of truth. Getting them into the public repository is a manual export. For each export, a maintainer begins with a clean, up-to-date checkout of the private `main`. The maintainer then reviews the full diff of the export against a checkout of the public repository, and finally commits and pushes the result themselves. Every export therefore passes through a person's hands and a full diff review.